**Why is `skill_name` an unreadable id on some rows?**

*I built a dashboard on the Claude Enterprise skill analytics endpoint and labelled everything with `skill_name`. Half the labels look like random identifiers, and my manager can't tell what they are. What should I show instead?*

In Get Skill Usage (`GET /v1/organizations/analytics/skills`, which needs a `read:analytics` API key), `skill_name` is the name of the skill, but it can be an opaque skill id for user and organization skill types and for skills delivered by plugins. The companion field `skill_display_name` supplies a human-readable name for such rows.

Organization-shared skills resolve to a display name, as do skills from your organization's own plugins, meaning its plugin marketplaces and its library. Since `skill_display_name` can be null, for example when `skill_name` is already readable, fall back to `skill_name`.